# Code review: a first Vertex AI request with the Anthropic Python SDK

A learner in the Claude Academy course "Claude with Google Cloud's Vertex AI" submitted this cell. The `client` variable is an `AnthropicVertex` instance, the SDK's client for Google Cloud's Vertex AI.

```python
message = client.messages.create(
    model="claude-haiku-4-5@20251001",
    messages=[
        {
            "role": "user",
            "content": "What is quantum computing? Answer in one sentence"
        }
    ]
)
```

**Must fix: `max_tokens` is missing.** The `create` function is the core of requesting anything from Claude, and three parameters are required: `model` for the model's name, `max_tokens` for the limit on response length, and `messages` for the conversation history.

**On choosing the value.** A setting of 1000 is fine even for a one-sentence answer. The number works as a ceiling: `claude-haiku-4-5@20251001` writes the response it finds appropriate, does not aim for 1000 tokens, and stops if it would exceed them.

**Suggestion: move the model ID into a variable.** The course assigns it to `model` so that the ID isn't retyped across a notebook.

**Keep: the model choice.** Do not upgrade it during the course. Both `claude-haiku-4-5@20251001` and an SDK version below 1 (`anthropic[vertex]<1`) are pinned throughout, since newer models and package versions reject settings from later lessons, such as temperature and prefilled assistant messages.

The revised cell:

```python
model = "claude-haiku-4-5@20251001"

message = client.messages.create(
    model=model,
    max_tokens=1000,
    messages=[
        {
            "role": "user",
            "content": "What is quantum computing? Answer in one sentence"
        }
    ]
)
```